**Microsoft 365 reads without a prompt in the Claude tab**

A user in the Claude tab of Claude Desktop on a third-party (3P) deployment may see Claude call a read-only Microsoft 365 tool with no approval request. That is the expected default from version 20.3155.0 onward, provided the administrator has set no `toolPolicy`. Starting with version 20.12914.0, and also with no policy, an approval for most Microsoft 365 write tools can last longer. Both behaviors belong to the built-in Microsoft 365 connector, the bundled MCP server named `microsoft365`.